Priya keeps her company's infrastructure in Terraform. A coworker has already set up, in claude.ai, the access that Claude gets in the engineering Slack channel, and Priya wants to read that setup from her own configuration.

The Anthropic Terraform provider includes a data source for this, `anthropic_beta_claude_tag_bundle`. It looks up a Claude Tag Bundle, a named set of access that Claude can use in a Slack channel or a Slack workspace, by the Bundle's identifier.

```hcl
data "anthropic_beta_claude_tag_bundle" "engineering" {
  bundle_id = "capp_..." # replace with the Bundle's identifier
}
```

Her configuration uses `source = "anthropics/anthropic"`, the only official source address for the provider, and `terraform init` installs it from the Terraform Registry. The provider is in public beta, so breaking changes may require updates to her configuration.